The organizer of an online panel series wants smooth footage of whoever is talking at the moment, at moderate picture quality. Her video technician needs the numeric settings that produce it.

The media-types reference in the Zoom plugin for Claude gives an example Zoom RTMS configuration that fits: H.264 at 720p, showing the single active speaker.

```javascript
const videoParams = {
  codec: 7,         // H.264
  resolution: 2,    // HD 720p
  fps: 25,
  data_opt: 3       // Single active speaker
};
```

Every field has alternatives. The codec can be H.264 (7), JPG (5) or PNG (6). The resolution can be SD (1), HD 720p (2), FHD 1080p (3) or QHD 2K (4). The frame rate runs from 1 to 30 fps and is typically 25. The data option, `data_opt`, can be single active (3), speaker view (4), gallery view (5) or single individual stream, which was added in March 2026.